**Doesn't `bypassPermissions` skip every check? Claude Code still stopped an `rm -rf` on my working directory.**

That mode has a few exceptions, and critical-path removals, meaning `rm` commands on targets such as your working directory itself, are among them. The default depends on where you run Claude Code:

- **Terminal:** it asks you to approve. In v2.1.281 and later the prompt can show a two-minute countdown, but a prompt from an in-process teammate or a subagent started in the background has none.
- **VS Code extension's chat panel and the Desktop app:** it denies the removal unless a `PermissionRequest` hook allows it.

Keep in mind that `bypassPermissions` is meant for isolated containers and VMs only.